**Testing that a customer's access token is limited to that customer**

To verify the limits of a Linked billing access token in the Claude Platform OAuth beta, send two requests that ought to fail. First, use the token while naming one of your user profiles other than the one tied to that customer; the Claude API should answer `400 invalid_request_error`. Second, refresh the tokens, wait a few minutes, and call again with the old access token; this time the answer should be `401 authentication_error`.